Rosa owns a small bakery and already does much of her desk work in Claude. She keeps switching to another window to look after her shop's public page on Google, where customers leave reviews and check her details, and she wonders whether she can handle that work in Claude too.

The Claude marketplace on claude.com lists a plugin for this, called Google Business Profile by Markifact. It lets users manage their Google Business Profile reviews, posts and profiles in Claude; the listing's own words are "Manage reviews, posts and profiles in Claude." Those three things are what Rosa goes to the other window for. She can find the listing at https://claude.com/marketplace/plugins/google-business-profile-by-markifact, under the name Google Business Profile by Markifact.